**Q: Our designer is curious: when a customer gets bounced over to Claude to approve us, how do they know it's our product asking?**

Claude's approval page, hosted on `auth.claude.com`, identifies you using your OAuth app, which is your product's registration with Anthropic. The customer sees three things about the app: its name, its logo, and what it asks for.

That makes the name and logo customer-facing, so pick ones that people will recognize from your product. In Linked billing, the person who can approve on that page is an Admin or Billing role holder deciding whether their Claude organization will pay for usage in your product. An Admin of your Claude organization creates the app in the Claude Console. Claude Platform OAuth is in beta, and its behavior can change.